# Listing Zoom meeting polls and creating them in a batch

Listing a meeting's polls and creating polls in a batch are separate endpoints from the single-poll ones, and the Zoom plugin for Claude (partner-built, in the anthropics/knowledge-work-plugins repository) records distinct granular OAuth scopes for them in its `granular-scopes.md` file. The listing endpoint, "List meeting polls", maps to `meeting:read:list_polls`. The batch endpoint, "Perform batch poll creation", maps to `meeting:write:batch_polls`. Besides these unsuffixed strings, the file shows an `:admin` variant and a `:master` variant of each, for example:

```
meeting:read:list_polls:admin
meeting:write:batch_polls:master
```